**The Patchstack plugin for Claude is just a single setup skill, right?**

No, it comes with two skills. The Patchstack listing in the Claude marketplace shows them under "What's included", and they are named "setup" and "next". The "setup" skill gets Patchstack set up in the current JS/Node project. The "next" skill is for afterward: it reports where the project's Patchstack setup stands and names the one thing to do now. So "setup" is only half of what the Patchstack plugin includes, with "next" as its follow-up.